**Q: What's the smallest Python chat loop that survives very long conversations on the Claude API? A summary of the old material is fine with me.**

Turn on threshold compaction (beta), which summarizes older context once input tokens reach a trigger, and continue from the summary alone:

```python
messages.append({"role": "user", "content": user_message})
response = client.beta.messages.create(
    betas=["compact-2026-01-12"],
    model="claude-opus-5-6",
    max_tokens=16000,
    messages=messages,
    context_management={
        "edits": [
            {
                "type": "compact_20260112",
                "trigger": {"type": "input_tokens", "value": 100000},
            }
        ]
    },
)
messages.append({"role": "assistant", "content": response.content})
```

The last line matters most. Store all of `response.content` as the assistant message, not only the reply text. When the API compacts, the summary arrives as a `compaction` block inside that content, so appending everything sends the block along on later requests with no special handling.